# Counting problems: requests and messages in a manual browser loop

The problems use Anthropic's sample loop for the beta browser toolset in the Python SDK, run without the tool runner. `browser` is the driver that operates the browser. The loop starts with one `user` message and repeats these steps inside `for _ in range(MAX_TURNS)`, where `MAX_TURNS = 10`:

1. Request a response from `claude-opus-5-6` with `max_tokens=1024`.
2. Append an `assistant` message containing the entire `response.content`.
3. Collect the driver's calls and `break` if there are none.
4. Append a `user` message with the results.

Step 3 in code:

```python
calls = [
    block
    for block in response.content
    if block.type == "tool_use" and block.toolset_name == browser.toolset_name
]
if not calls:
    break
```

**Problem 1.** The third response is text only. How long is `messages`?

Six. There is the opening message, two full turns of two messages each, and the last `assistant` message. The empty `calls` list ends the loop before step 4.

**Problem 2.** A response holds five toolset calls and the second fails. How many `tool_result` blocks follow?

Five, all in one `user` message and ordered as the calls were. Two came from running calls. The other three answer calls that were skipped, because the browser use tool requires a stop at the first failure.

**Problem 3.** Every response contains a toolset call. How many requests go out?

Ten, leaving 21 messages that alternate between roles. The results of the tenth turn are appended, but the loop sends no eleventh request.

**Problem 4.** Is the ceiling different in TypeScript?

No. That version writes `for (let turn = 0; turn < MAX_TURNS; turn++)` with the same constant, model and token limit.